**The (+) button and drag and drop in Claude**

The (+) button in Claude's chat bar is one of two ways to upload a file. Clicking it lets the user browse through their files and pick one. The alternative is drag and drop: files can be dragged into the chat box area and released there. Either method works for giving Claude a file such as a procedure document in PDF form.